**Token counts and images when leaving Claude Opus 4.6, 4.5 or 4.1**

Higher token counts are expected when Messages API code moves from Claude Opus 4.6, Claude Opus 4.5 or Claude Opus 4.1 to Claude Opus 5.6, because the same text can take more tokens. Raise your limits and estimates to make room. Applications that send images have two further values to recheck on Claude Opus 5.6: their costs and their coordinates. These items are listed only for those three starting models.